**I've wired up plenty of REST APIs, so I'm assuming there's one call to create an RBAC Group's Claude Code managed settings and a separate one to update them later. Is that how the Claude API does it?**

No, a single endpoint handles both cases. In the beta Claude API, Set RBAC Group Claude Code Managed Settings creates or replaces an RBAC Group's Claude Code managed settings. It is a `POST` to the path of the group, identified by `{rbac_group_id}`:

```
POST /v1/organizations/claude_code/managed_settings/rbac_groups/{rbac_group_id}
```

You send this request to give a group its settings for the first time, and you send the same request to replace settings that the group already has. The other operations on this resource are list, get and delete.